The Apollo.io connector for Claude surfaces three kinds of signals about companies: hiring, funding, and headcount growth. Its Claude marketplace listing says that these signals come from company data and job postings. They fit the connector's headline purpose, which includes finding leads by hiring and funding signals through Apollo, a B2B sales intelligence and sales engagement platform.